**Building a rotation dashboard for Claude keys. Which field holds the expiry, and which calls return it?**

The field is `expires_at`, and it comes from the Admin API, the API for managing your organization. Two operations report it for Developer API keys: List API Keys and Retrieve API Key. For a quick manual check, the API keys table in the Claude Console shows each key's expiration too.

Use the value to rotate ahead of time. A key's expiration can't be extended, and after it passes, requests with that key return a 401 `authentication_error` and the key can't be reactivated. Have the dashboard flag keys whose `expires_at` is approaching, so that a replacement key is created and deployed while the old one still works.